**Telling your own share from someone else's in the Zoom Meeting SDK**

A Windows app built on the Zoom Meeting SDK can distinguish its own screen sharing from another participant's. According to the partner-built Zoom plugin's Windows guide (anthropics/knowledge-work-plugins), another person beginning or ending a share is reported as `Sharing_Other_Share_Begin` or `Sharing_Other_Share_End`, while the app's own start and stop appear as `Sharing_Self_Send_Begin` and `Sharing_Self_Send_End`. Viewing another person's share corresponds to `Sharing_View_Other_Sharing`. All five belong to the `SharingStatus` enum.

```cpp
case Sharing_Other_Share_Begin:
    std::cout << "User " << userId << " started sharing" << std::endl;
    if (m_onStarted) m_onStarted(userId);
    break;
```